**Q: When someone closes my MCP elicitation form instead of answering it, I suspect that isn't quite the same as them refusing. Should I handle those two cases separately?**

Your suspicion is correct. Elicitation, the MCP feature that asks a user for form input during a tool call, reports an explicit no as `decline` and a dismissal (escape, or clicking away) as `cancel`. The elicitation reference of the `build-mcp-server` skill in Anthropic's `mcp-server-dev` plugin advises treating them differently if it matters, because `decline` is intentional while `cancel` might be accidental. The advice is conditional: the reference's own `delete_all` examples make no distinction and answer "Cancelled." to anything other than a confirmed `accept`.